# Design note: code intelligence in Claude Code for a TypeScript monorepo

**Context.** Our team uses Claude Code in terminal sessions on a TypeScript monorepo. Developers have added a team marketplace that lists its own code intelligence plugin for TypeScript, meaning a plugin that connects Claude Code to a language server. Anthropic's official marketplace lists `typescript-lsp` for the same language.

**Which plugin gets recommended.** Claude Code's **LSP plugin recommendation** dialog draws on the marketplaces a developer added and on the official one that Claude Code registered. It needs a listed plugin for the edited file's extension, and that plugin's binary must be installed. When two marketplaces cover the same extension, the official plugin wins, so developers with `typescript-language-server` installed are offered `typescript-lsp`. Anyone who wants the team plugin shouldn't count on the dialog to suggest it. The official plugin can also be installed directly:

```
/plugin install typescript-lsp@claude-plugins-official
```

**What navigation can touch.** Claude looks up symbols with its `LSP` tool, which queries the running language server. The tool is read-only, so lookups can't modify the repository.

**Known risks.**

* In a monorepo, diagnostics may be false positives that call an import unresolved when it isn't.
* Memory use rises while the language server indexes the project.
* The server may fail to start. The signs are `Executable not found in $PATH` on the **Errors** tab of `/plugin`, or Claude never reporting TypeScript diagnostics.

**Out of scope.** Cloud sessions get no diagnostics or code navigation from these plugins, because Claude Code doesn't start plugin language servers in them.